Developers are free to ship a speed change to a Claude API application before any eval has tested its effect on answers. Whoever later reads the commit history, the diff or the report should still be able to tell that this happened. Those records also should not claim a saving of some number of seconds unless timing runs produced it. The marker that stays with the change in all three places is the phrase "quality not checked".